The `/v1/messages` endpoint belongs to Claude's Messages API, and with a `search_results` source it is the scope named for the data handling status of search results. That status has two parts. HIPAA is Eligible. Zero data retention is also Eligible, although restrictions apply to Covered Models. Search results are the `search_result` blocks that let Claude cite content you provide, using the source and title you attach.